# True or false: five claims about controlling Claude's output

Each claim concerns the Claude Messages API. A *prefill* is developer-written text in an `assistant` message at the end of `messages`, accepted only by Claude 4.5 and earlier models that aren't retired on the platform in use.

**"Any hand-written `assistant` message is a prefill."** False. Only the last message qualifies, and one placed earlier is plain history. A real prefill sets how the response starts, and the response returns the continuation without repeating the prefill. Code that sent `The answer is (` and received `C` joins them to get `The answer is (C`.

**"A trailing space in a prefill is harmless."** False. On Claude 4.5 and earlier models, a prefill ending in whitespace draws a 400 error, whose `message` states the cause.

**"A prefill and structured outputs can share a request."** False. On those same models, a prefill together with `output_config.format` is also a 400 error. For JSON that follows a schema, drop the prefill, finish with a `user` message and use structured outputs alone. A schema `enum` limits a value to fixed options, apart from capitalization on Claude 5.5 and earlier models.

**"A prefill with extended thinking enabled goes through without an error."** True, with a catch. On Claude 4.5 and earlier models, setting `thinking.type` to `enabled` beside a prefill succeeds, but the API handles the request as if thinking were off and returns no `thinking` block.

**"An empty `thinking` field means no thinking was billed."** False. A `thinking` block has an empty `thinking` field when the request doesn't ask for a summary. The thinking is billed as output regardless: one `claude-opus-5-6` response with a single-letter answer showed 31 output tokens. Lowering the effort level uses fewer.